Don't expect a one-to-one match between requests to a Claude Platform workspace and Anthropic's calls to your encryption key. Anthropic's calls become visible after the key takes effect, which can take up to a day after saving on a workspace that already serves traffic, but there isn't a call per request. The place to see them is the audit log of the customer-managed key attached for Enterprise Frontier Safeguards, which is in beta.